A week after sending clarifying questions about a fabricated housing, an inside sales coordinator has heard nothing back. She wants the request to come up again instead of sinking out of sight.

The rfq-to-quote skill in Claude for Manufacturing handles this by surfacing the inquiry as stale once an interval passes. The interval comes from `MFG_RFQ_STALE_DAYS`, from the profile, or is 5 business days by default, as set out in the `customer-inquiry-intake` skill. A stale inquiry carries its provisional bid/no-bid recommendation and the questions still open, so the estimator can either quote it with exclusions or drop it deliberately. An inquiry the estimator has already declined is never surfaced as stale, because that decision has been made.